`contact_group:write:member`, `contact_group:delete:member` and `contact_group:read:list_members` are the granular OAuth scopes for membership of Zoom IM directory groups. The Zoom plugin's granular scopes reference, part of Anthropic's knowledge-work-plugins repository, ties the first to "Add IM directory group members", the second to "Delete IM directory group member" and the third to "List IM directory group members". Each scope carries an `:admin` or `:master` suffix, for example `contact_group:write:member:admin` or `contact_group:read:list_members:master`.